After a capital call goes out in Juniper Square, three questions come up: who still owes money, was the notice published to them, and did they open it? Investors who have paid only part of the amount belong on the list of those who still owe. The skill that answers these questions is capital-call-follow-up, included in the Juniper Square plugin for Claude.